**Questions and answers: waiting, timeouts and refused writes in Claude Code 2.1.301 and 2.1.302**

Claude Code is Anthropic's agentic coding tool. These answers cover what it does when work has to wait, fails or is not carried out.

*Does unattended retry mode have to wait for a usage limit to reset?*
Not as of 2.1.301. Unattended retry mode is the mode tied to `CLAUDE_CODE_RETRY_WATCHDOG`. That release added `CLAUDE_CODE_RETRY_WATCHDOG_MAX_USAGE_LIMIT_WAIT_MS`, which lets the mode end a request at a usage limit whose reset is too far away instead of waiting for it.

*How many prompt and agent hooks can run at once?*
A hook runs in response to an event. Version 2.1.302 changed prompt and agent hooks so that at most 12 of one event run at a time.

*What happens to the hooks beyond that number?*
They wait their turn.

*When does the `.catch` handler of a mod's hook run?*
Mods also have hooks, and version 2.1.301 narrowed `.catch` to two triggers: the hook throws, or the hook times out.

*Is `.catch` consulted for events that arise beneath the hook's own calls?*
It is not. After the 2.1.301 change, those events skip that hook without asking its `.catch`.

*How does a mod learn whether a variable write went through?*
It looks at the value that `$.env.set` resolves with. From 2.1.301 that value is `{}` once the variable has been set or unset. When the write is not made, the value is `{ deny }`, which gives the reason.